Preserved thinking's prefix checks can apply when earlier turns of a Claude API conversation are edited. The details depend on the edit and the model, and `https://platform.claude.com/docs/en/build-with-claude/preserved-thinking/prefix-checks.md` spells them out. It states which edits are checked, on which models the checks run, what a failed check does on each of those models, and how an application should handle both outcomes.